A hackathon prototype for a bike-share help desk gets "bad request" from every safety-related call it makes, whether it lists open matters or opens a flagged chat. The developer has rewritten the request parameters three times with the same result.

When all requests fail alike, the parameters of any single one are not the first place to look. On Claude Platform, if every Safety Cases API request returns a 400 error, there are two things to verify. One is that the Compliance API is turned on; if it isn't, follow the steps to set up the Compliance API. The other is that each request sends the `anthropic-version` header. She should check both rather than stop at the first. A 400 that appears only when reading a flagged message is a different symptom, and its cause is reported in `error.details.error_code`.